**Cascading changes and the webhooks they produce in Claude Managed Agents**

Some Managed Agents resources contain or depend on others, so a single action can alter several objects. Whether each affected object gets its own webhook depends on the resource family.

Vaults report their cascade item by item. A vault emits `vault.created`, `vault.archived` and `vault.deleted`, and each credential inside it has the parallel `vault_credential.created`, `vault_credential.archived` and `vault_credential.deleted`. Deleting a vault that holds three credentials yields one `vault.deleted` and three `vault_credential.deleted` events. Archival propagates as well: `vault_credential.archived` looks the same whether the credential was archived on its own or along with its vault.

Scheduled deployments react to their agent. `deployment.archived` can follow a direct archival, but it also fires when the agent is archived or deleted, so a deployment may be archived although nobody touched it. The remaining deployment types are `deployment.created`, `deployment.updated` (a property such as the schedule changed), `deployment.paused`, `deployment.unpaused` (the schedule resumes) and `deployment.deleted`.

Memory stores cascade silently. Deleting a store, including one that was already archived, removes its memories and their versions, yet `memory_store.deleted` is the sole notification. An application that mirrors individual memories has to clear all of them when that one event arrives.

Deletion changes the usual handling pattern, in which the receiver reads the thin payload and fetches the resource for its current state. After `session.deleted`, `vault.deleted`, `vault_credential.deleted`, `agent.deleted`, `deployment.deleted`, `environment.deleted` or `memory_store.deleted`, nothing remains to fetch, and the event itself is the final word. Delivery order is not guaranteed, so a `.deleted` event can arrive ahead of the `.archived` event for the same resource.